Sending a badly formatted workspace value and sending none at all fail differently in a Workload Identity Federation token exchange with Anthropic. The format mistake, meaning anything other than a well-formed `wrkspc_...` ID or the deprecated literal `default`, gets `400 invalid_request_error` with a message that states the expected format. The omission gets `401 authentication_error`, and it applies when the federation rule is enabled for more than one workspace or for all of them. Both failures trace back to the request's `workspace_id` field.